Okoro's research lab shares simulation code on GitHub and takes pull requests from outside forks. His security workflow installs packages and signs in to a service before scanning, and he wonders what outsiders can trigger.

The Claude Security plugin's CI guide gives two precautions for external branches, which are branches in another repository. First, leave GitHub's settings "Send write tokens to workflows from pull requests" and "Send secrets to workflows from pull requests" off.

Second, Okoro's own steps before the action run for an external branch too. The guide says to give each install or sign-in step this condition:

```yaml
        if: github.event.pull_request.head.repo.full_name == github.repository || !github.event.pull_request
```

With it, the step runs when the pull request's branch is in Okoro's repository, or when the event has no pull request.